On most laptops at a design agency, connecting Claude to Microsoft shows the system account picker. On two managed machines, a Mac and a Windows PC, a browser tab opens instead.

The picker belongs to the OS identity broker, which the local Microsoft 365 connector in Claude Desktop on 3P uses on Windows and macOS when the device is set up for it. Seeing a browser where the broker was expected has different causes per platform. On macOS, Company Portal is not installed, the SSO configuration profile is not deployed, or the broker redirect URI is not registered on the connector's Entra app. On Windows, the device is not Entra-joined or Entra-registered, or the `microsoftAuthBroker` configuration key is set to `disabled`. The administrator re-checks the brokered sign-in requirements for each machine.